A committed `.claude/settings.json` isn't limited to teammates' own clones of the repository. Claude Code cloud sessions outside a project's threads read it as well. The reason is where such a session begins: a cloud session with one repository starts inside the clone, so the team settings file committed to that repository applies there too.